Claude, according to Anthropic, is relied on by local governments, national agencies, and international institutions. Anthropic presents it as added capacity for government teams, which it says have more work than headcount allows. The tasks it lists are document review, research, drafting, case processing, and coding. Claude does this work with reasoning that teams can review before they decide, Anthropic says.